**Q: Say I trace a clause and it turns out none of the amendments ever touched it. My understanding is that amendment-history just tells me the original wording still governs. Have I got that right?**

You have. For a provision never amended after the base agreement, Mode 2 (the provision trace) of the amendment-history skill in the commercial-legal plugin of Anthropic's claude-for-legal repository gives Claude this statement to use:

> "This provision has not been modified by any amendment. Original language controls. §[X.X], base agreement, [date]."

The placeholders are filled with the provision's section number and the base agreement's date. The answer therefore says that no amendment modified the clause, says that the original language controls, and cites where that language appears.